**Reading the log for certificate files**

Jonas, a platform engineer, gave Claude Code three files: the company's certificate authority (CA) certificate, a client certificate, and a client key. The last two are for mutual TLS (mTLS), where the client also presents a certificate. Requests fail, and he can't tell which file is at fault.

He starts Claude Code with `claude --debug` and opens `~/.claude/debug/<session-id>.txt`. Each file that loaded has a confirming line:

```text
CA certs: Appended extra certificates from NODE_EXTRA_CA_CERTS (/etc/ssl/certs/corp-ca.pem)
mTLS: Loaded client certificate from CLAUDE_CODE_CLIENT_CERT
mTLS: Loaded client key from CLAUDE_CODE_CLIENT_KEY
```

The lines name the environment variable that supplied each file. When Claude Code can't read one of them, the log shows a `Failed to read` or `Failed to load` line in its place, along with the reason. Jonas searches for those two phrases to find the problem file.